The `done` flag on a `caption-message` payload decides how the Zoom plugin's React `LiveTranscription` example (Zoom Video SDK for Web) stores a caption. If `done` is true, the key is deleted from the interim Map and an entry with `isFinal: true` is appended to the `transcriptions` state. If it is false, the entry is set in the Map with `isFinal: false`, and a copy of the array forces a re-render.

```typescript
if (done) {
  interimMap.delete(key);
  setTranscriptions(prev => [...prev, {
    displayName,
    text,
    timestamp,
    isFinal: true,
    source,
  }]);
} else {
  interimMap.set(key, {
    displayName,
    text,
    timestamp,
    isFinal: false,
    source,
  });
  // Force re-render
  setTranscriptions(prev => [...prev]);
}
```